# Decision guide: will `"onFailure": "block"` help this Claude Code hook?

Setting `"onFailure": "block"` turns a hook's failure into a blocked action. Work through these questions before adding it.

**Which event is the hook on?**

- `PreToolUse`: yes. A failure blocks the tool call, as exit code 2 would.
- `UserPromptSubmit`: yes. A failure blocks the prompt.
- `PermissionRequest`: yes, with its own rule. Instead of following exit code 2's behavior, a failure denies the request.
- `Stop`, `SubagentStop`, `TaskCompleted`, or `TeammateIdle`: no. Exit code 2 on these tells Claude to keep working, and Claude can't fix a hook that won't run, so the field has no effect.

**Does it run in the background?** A command hook that sets `async` or `asyncRewake` is unaffected by the field.

**Is it an HTTP hook?** Use Claude Code v2.1.295 or later and check what the endpoint sends. A failed connection or a non-2xx status counts as a failure. A 2xx response also fails when its body is neither empty nor a JSON object, so an endpoint that replies with the plain text `OK` would block the action. Return an empty body or a valid JSON object.

**Is it an `mcp_tool` hook?** This type, which calls a tool on an MCP server, needs v2.1.328 or later. The hook fails when the server isn't connected or the tool returns an error. With `"block"` on an event such as `PreToolUse` or `UserPromptSubmit`, the tool's answer matters too. An empty answer, `{}`, or JSON that sets a hook output field other than `reason` is accepted, while any other non-empty answer counts as a failure. JSON containing only `reason` therefore blocks.